Filtering logic in a Bedrock streaming loop can become dead code on the `anthropic` Python SDK 1.x, because the SDK itself now skips event types it does not know. Removing such a filter is safe. The opposite situation is a real loss: anyone who used invocation metrics from the stream no longer gets them in 1.x and is asked by the SDK to open an issue. The frame behind both cases is `amazon-bedrock-invocationMetrics`.